**Which Java SDK release covers the 5-6 models, thinking titles and schema enforcement failures**

Support for a failed schema enforcement reached the Anthropic Java SDK in two steps. It appeared first as a stop reason in 3.26.0 (2026-12-21) and then among the beta `stop_details` types in 3.27.0 (2026-12-22), under the name `schema_enforcement_failed` both times. The earlier of those releases also introduced thinking titles as a beta feature, along with two models: `claude-opus-5-6` and `claude-sonnet-5-6`.